**Q: I assumed I could enable Bash diff recording for the whole team by committing `"bashEditDiffEnabled": true` to `.claude/settings.json`. Is that right?**

It won't work. Claude Code (v2.1.269 or later) accepts a `true` for `bashEditDiffEnabled`, the key that records which files changed in a Git repository during a Bash command, only from user settings, JSON passed with `--settings`, or managed settings. Neither `.claude/settings.json` nor `.claude/settings.local.json` can turn the recording on. For a team, have each person set it in `~/.claude/settings.json`, or have your organization deploy it through managed settings.

The opposite value behaves differently. A `false` in either repository file does turn recording off, unless a settings file with higher precedence sets `true`.